A high usage count in Claude Enterprise might reflect just one keen team, and a low one might belong to a group that never received proper enablement. Because the same pattern on the dashboard can usually be traced to several causes, the number points an admin toward a place to investigate without settling the explanation. For that reason, adoption numbers are read as diagnostics and not as proofs.